**Grounding rules in `SUMMARIZE_PROMPT`**

`SUMMARIZE_PROMPT`, the profile-writing template in the Claude Cookbook guide "Knowledge graph construction with Claude", keeps entity profiles tied to the documents in two ways. It ends with a ban on unsupported facts, and it lets the time range hold "unknown" or "ongoing". In the sample run of this Python notebook, `claude-sonnet-5-5` gave the Apollo program "1960 – unknown" and remarked that no exact end date was stated, while Kennedy Space Center received "1968 – ongoing".

```text
For the time range, use YYYY or YYYY-MM format, or "unknown"/"ongoing" where appropriate. Do not invent facts not supported by the excerpts.
```